Mythos models can run Claude Managed Agents sessions with async tools, the beta feature that keeps an agent working during tool calls, on the Claude API or on Claude Models on Google Cloud (Anthropic managed). The supported versions are Claude Mythos 5.2 (`claude-mythos-5-2`), Claude Mythos 5.1 (`claude-mythos-5-1`), and Claude Mythos 5 (`claude-mythos-5`). Claude Platform on AWS is not an option for this pairing, since it lists no Mythos model for the feature.